**Disable API Key (Claude API)**

Disable API Key is the Claude API endpoint at `POST /v1/organizations/api_keys/{api_key_id}/disable`. Calling it turns one API key off, and the key remains off until it is enabled again. After the call, the key's `status` field changes to `inactive`, and the API refuses any request that uses that key.